**I'm new to Anthropic's financial-services repo. What format does the earnings update come out in, and where are the page templates?**

It comes out as a Word document. In Step 13 of its workflow, the earnings-analysis skill in the anthropics/financial-services repository tells Claude to use the DOCX skill to build an earnings update report of 8-12 pages. The workflow file lists only the key steps for assembling it. For the complete page-by-page templates and the formatting requirements, it points to a separate reference file named `report-structure.md`, so that is the file to open if you want to see exactly how each page should be laid out.